`.errorType()` is a method on `AnthropicServiceException`, an exception class from `com.anthropic.errors` in the Claude Java SDK. It returns `Optional<ErrorType>` so that code can classify an error programmatically. Possible values include `RATE_LIMIT_ERROR` and `OVERLOADED_ERROR`, and `.ifPresent(...)` reads the value when one is there.

```java
try {
    client.messages().create(params);
} catch (AnthropicServiceException e) {
    e.errorType().ifPresent(type ->
        System.out.println("Error type: " + type)  // RATE_LIMIT_ERROR, OVERLOADED_ERROR, etc.
    );
}
```